`--shutdown-drain-sec` is a flag for the orchestrator of a Claude Code self-hosted environment, a public beta on Team and Enterprise plans. On `SIGTERM`, it gives running `spawn-runner` hooks, which start on-demand runners, up to the set number of seconds to finish, so a stop or restart doesn't cut them off. It requires Claude Code v2.1.299 or later, and older versions exit at startup with `error: unknown flag --shutdown-drain-sec`. This command allows 70 seconds:

```bash
claude self-hosted-runner orchestrator \
  --environment-secret-file /etc/claude/environment-secret \
  --hooks-dir /etc/claude/hooks \
  --shutdown-drain-sec 70
```